**Q: I assumed that cutting text into equal-length pieces was harmless, since no characters get lost. Is there any real downside for RAG?**

All the characters survive, but the pieces can still be poor. Equal-length splitting is called size-based chunking, and in a RAG (Retrieval Augmented Generation) pipeline built with the Claude API it has three clear downsides. First, words get cut off mid-sentence: one chunk can end with "signific" while the next starts with "ant", or "Software Engineeri" can be followed by "ng". Second, each chunk loses important context from the text around it. Third, a section header might be separated from the content that it introduces. Adding overlap, so that each chunk includes some characters from its neighbors, addresses these problems.